Engineers at a manufacturing company log in to everything through the corporate identity provider (IdP), and none of them has a Google account. The IT manager wants them to use Claude Desktop on 3P with Vertex AI and dreads creating hundreds of Google identities for one app.

Workforce Identity sign-in avoids that. When `inferenceVertexWorkforceAudience` is set, sign-in uses the organization's own IdP plus an exchange at GCP STS (Google Cloud's security token service) instead of a Google identity. The key, shown as "Workforce Identity audience", is a string available since version 1.10628.0, and its value is the audience of the workforce-pool provider. The IdP itself is described in `inferenceVertexWorkforceOidc`.

If a bootstrap server delivers the audience, users must approve it, unless machine-scoped device management set that server's address; `trustBootstrapDelivery` overrides that default.